**Is the feature where you describe a mood and get a custom playlist meant for Spotify Premium accounts?**

That is correct. The Claude marketplace listing for the Spotify plugin states: "Spotify Premium listeners can describe a vibe and get a personalized playlist made to match." A Premium listener tells Claude what kind of feel they want, and a personalized playlist is made to fit that description. Of the capabilities in the listing, this is the one for which Premium listeners are named. The descriptions of the others, such as asking for songs or albums, finding podcasts and audiobooks, and switching playback devices, do not mention Premium.